**Q: I use Claude Duet and have several scheduled tasks set up. What happens to all of that when my paid plan runs out?**

After your paid Claude plan ends, you can't open Claude Duet, and your scheduled tasks are put on hold. Your Claude Duet data isn't deleted: Anthropic keeps it so that it's there if you resubscribe. If you would rather Anthropic not keep it, delete your Claude Duet data before the plan ends. For a cancelled Pro, Max, or Ultra subscription, the plan ends at the close of the current billing period, so that is your deadline for deleting the data.